**Questions and answers on Stage 3 of attack-surface-analysis**

*What is Stage 3?*
In the attack-surface-analysis skill of the Claude Security plugin for Claude Code, Stage 3 is the Configuration Interaction Audit. It examines a target's runtime options, from both config file and CLI, for dangerous combinations.

*Does it hunt for bugs?*
No. Individual vulnerabilities may surface during the work, but they are a byproduct and not the aim of the stage.

*Does Claude try every pair or triple of options?*
It is told never to enumerate option tuples, because the number of combinations over N options is exponential. Each candidate is derived from the code, either from a guard condition at a security enforcement point, where a check actually executes, or from a place where option values meet. The analysis is therefore linear in enforcement points and code connections.

*What is an inconsistent combination?*
It is the second of the audit's two finding classes. The code requires some assignment of options to be excluded, yet the program accepts it with no error, no warning and no documented description. The consequence takes one of three forms: an enabled feature cannot be used although its code is still reachable, attack surface that the combination implies is off can still be reached, or two mutually exclusive features are left without a defined winner.

*What must accompany a finding?*
Each one is proved with a recorded trace. The fixes that Claude proposes are meant to reject inconsistent configurations at load.

*May Claude look things up online during the audit?*
No. It must never reach out to the internet, for any reason.